**The Claude apps gateway Ingress on EKS**

The Ingress is the front end of Claude apps gateway on Amazon EKS. The AWS Load Balancer Controller manages it and provisions an internal Application Load Balancer (ALB) from it. Among the annotations that the AWS example sets are these four:

- `alb.ingress.kubernetes.io/scheme: internal`
- `alb.ingress.kubernetes.io/target-type: ip`
- `alb.ingress.kubernetes.io/certificate-arn`, set to the ACM (AWS Certificate Manager) certificate
- `alb.ingress.kubernetes.io/load-balancer-attributes: idle_timeout.timeout_seconds=3600`

The 3600-second idle timeout leaves a margin above the gateway's streaming keepalive.